Compliance teams that want their audit process to cover Cowork sessions begun in claude.ai on the web or on a mobile device have had a route to do so since August 3, 2026. On that date Anthropic announced, as a beta, that transcripts of these sessions can be retrieved by organizations on Claude Enterprise. The interface that provides them is the Compliance API.